Adspirer Social Ads, a paid social agent for Meta Ads and TikTok Ads in the Claude marketplace, handles audiences, creative and copy, according to its listing. On audiences, it builds and refines targeting with lookalike audiences, custom audiences and retargeting. For creative, it runs tests and catches creative fatigue. It also writes ad copy and primary text and refreshes them.